Structured outputs, according to Anthropic, lets developers eliminate schema-related parsing errors and failed tool calls. It does so by ensuring that Claude's responses conform to a defined schema. Anthropic gives three example settings: extracting data from images, orchestrating agents and integrating with external APIs. The Claude Developer Platform feature launched in November 2025 for Claude Sonnet 4.5 and Claude Opus 4.1.